A video-production service lets Claude start rendering jobs through an async tool, one whose call can still be running after Claude's response ends. The backend loops until Claude stops asking for tools, then closes the job. Some conversations close before the render result ever comes back.

The cause is the exit condition. A basic manual tool loop on the Claude Messages API ends at the first response whose `stop_reason` isn't `tool_use`, the value that signals a tool call. With async tools, a response can end with `end_turn` while a call is still running, and that call's result has to be sent when it is ready.

Switching to the SDK tool runner, which automates ordinary tool execution, would not help: neither it nor the basic loop supports async tools. The service needs a dedicated async tool loop, built to support such calls.